# Four misconceptions about giving a Claude Managed Agents agent web access

These corrections apply to Claude Managed Agents in beta (header `managed-agents-2026-04-01`). They refer to this agent definition in the Anthropic Python SDK:

```python
from anthropic import Anthropic

client = Anthropic()

agent = client.beta.agents.create(
    name="Release Researcher",
    model="claude-opus-5-6",
    system="You look up library release information and summarize it.",
    tools=[{"type": "agent_toolset_20260401"}],
)
print(agent.id, agent.version)
```

**"Each prebuilt tool must be listed separately."** One entry of type `agent_toolset_20260401` enables the prebuilt set, which includes bash, file operations and web search. Individual tools are turned off through a `configs` list in that entry, for example `{"name": "web_fetch", "enabled": False}`. An agent should be given only the tools its work calls for.

**"Network access is part of the agent."** The call above supplies `name`, `model`, the system prompt in `system`, and `tools`, and it returns an object carrying an `id` and a `version`. Networking is configured on the environment, the separate resource that defines the sandbox.

**"Web search runs outside the sandbox, so sandbox networking cannot affect it."** The first half is right, since web search and web fetch do run outside. Still, an environment with `limited` networking applies its `allowed_hosts` list to them. If that list names no hosts, this researcher receives no search results and no pages. The remedy is to add the hosts it needs.

**"The hosts list is spelled the same in every SDK."** A C# or Go developer looks for `AllowedHosts`, and a Java or PHP developer looks for `allowedHosts`. Both are the `allowed_hosts` list under that language's name.